A connector's "Always allow" button in Claude for Outlook, such as "Always allow Microsoft 365 tools", appears on that connector's approval card. Until the user selects it, Claude asks for approval before every action through that connector. Connector approval also governs mail searches that Claude makes through the connector; the "Always allow mailbox search" switch, which covers the add-in's own access, does not apply to them. Some cards have no such button, including those for sending mail or Teams messages through Microsoft 365, and Claude asks each time for those.